**Claude Tag API: availability and request requirements**

The Claude Tag API is a beta API on Claude Platform, and only Claude Enterprise organizations can use it. Its beta header value is `experimental-claude-tag-2026-10-21`. Among its endpoints are those that manage a Bundle's domain entries, which allow or block the requests that they match. Every call to those domain endpoints must carry an Enterprise Admin API key together with the Claude Tag API headers.